`use_cache: false` is a setting accepted by the Claude API's web fetch tool, the server-side tool that retrieves page content, in version `web_fetch_20260309` and later. It bypasses the fetch cache. Its use should be limited to two situations: the user asks for fresh content, or the page being fetched changes quickly. In other cases, leave the cache in use.